Finding fresh roles, tracking applications, getting help with a resume and LinkedIn, and preparing for interviews are separate parts of a job search that one Claude marketplace plugin says it handles together. For interviews, its listing describes a guide drawn from the job seeker's own background and a story bank that stores their best answers. That plugin is Recruiter BFF (RBFF).